**`InvokeModelWithResponseStream` behind a gateway**

`InvokeModelWithResponseStream` responses from Amazon Bedrock arrive in a binary event-stream format with this header:

```text
Content-Type: application/vnd.amazon.eventstream
```

Any gateway or proxy placed between Claude Code and Amazon Bedrock must forward the body and headers, `Content-Type` included, exactly as Bedrock sent them. Configuring it this way fixes two problems: the `Bedrock streaming response has content-type` error and the fallback to a slower non-streaming path.